A chief operating officer is deciding whether to give AI access only to her engineers or to open it to operations and sales staff too. She asks how a software company that later shipped an AI product began.

CircleCI's work with Claude started broadly. The company encouraged teams across engineering, operations and go-to-market to experiment with it for prototyping, iteration and analysis. JP Leblanc, CircleCI's SVP Engineering, described the approach: "We encouraged teams to use AI to reimagine the art of what's possible." He tied the uptake to having one place to experiment: "By providing a single, robust platform for AI exploration, we saw adoption numbers soar." CircleCI also selected Claude to power Chunk, its autonomous agent for CI/CD maintenance.